Research preview tunnels are existing MCP tunnels in claude.ai that need extra reading ahead of a certificate authority (CA) replacement in Claude Enterprise. Their page displays a **Beta** badge or a **Beta token**, or is missing the **Connect tokens** section; any one of these is enough to identify them. For such a tunnel, go through "Upgrading from research preview" first and turn to the CA replacement afterward.